Wiring up a signup form, a startup founder wants each new person tied to their employer and to an open sale, and needs the right numbers for those links. In HubSpot these numbers are association type IDs, and the HubSpot plugin's API reference in anthropics/claude-tag-plugins lists the built-in ones. They are directional, and some pairs have a separate ID for the primary association.

- contact → company: 279 (primary: 1)
- company → contact: 280 (primary: 2)
- deal → contact: 3
- contact → deal: 4
- deal → company: 341 (primary: 5)
- company → deal: 342 (primary: 6)

Starting from the contact, the founder uses 1 for the primary company and 4 for the deal, each as `associationTypeId` with `associationCategory` set to `HUBSPOT_DEFINED`. When in doubt, the IDs should be confirmed live from `GET /crm/v4/associations/{from}/{to}/labels`, because a stale ID silently links the wrong records.